**Q: What comes with Bing Webmaster Tools by Markifact, and what does it connect to?**

A: The Claude marketplace listing for Bing Webmaster Tools by Markifact shows three items under "What's included." The first, named Markifact, is a connection to `api.markifact.com`. The other two are components named `bing-webmaster` and `getting-started`. As the listing describes them, `bing-webmaster` is for working in Bing Webmaster Tools through Markifact, on tasks such as checking Bing search performance and submitting URLs or sitemaps. The `getting-started` component teaches how to use the Markifact plugin and is meant for onboarding or guidance on the plugin's workflow.